**How to Rewrite a Vague Tool Definition for the Claude API**

In the Claude API, a user-defined tool is a function that your application offers to Claude, declared with a name, a description and a JSON Schema for its inputs. Suppose a library app has a tool called `books` whose description reads "Book data." Three steps improve it.

**Step 1: Make the name say what the tool does.** Specific names work better than broad ones, in the same way that `get_current_weather` beats `weather`. The word `books` could mean searching, reserving or renewing, while `search_library_catalog` names one action.

**Step 2: Expand the description.** Claude depends heavily on this text to work out when a tool applies and how to call it. State the trigger condition as well as the function, and describe each property.

```json
{
  "name": "search_library_catalog",
  "description": "Search the library catalog by title or author. Call this when the user asks whether the library holds a particular book.",
  "input_schema": {
    "type": "object",
    "properties": {
      "query": {
        "type": "string",
        "description": "The title or author name to look for"
      },
      "field": {
        "type": "string",
        "enum": ["title", "author"],
        "description": "Which catalog field to search"
      }
    },
    "required": ["query"]
  }
}
```

**Step 3: Try it on varied requests.** A definition that reads well still needs testing, so confirm across a range of scenarios that Claude uses the tool correctly. For this app, send a request with an exact title, one with only an author's surname, one that names two books, and one about opening hours, which the catalog cannot answer. For each, check whether Claude called the tool and whether `query` and `field` held sensible values.